**Decision guide: which Crunched capability fits the task**

Crunched is a Claude-based AI Excel analyst for finance and consulting. It works on a forward-deployed model, which means tailoring the product to each firm's modeling and data integration needs. Co-founder Michael Sakowski explained the approach: "Professionals aren't asking AI to create another DCF template—they already have those. They need help solving firm-specific pain points one at a time to drive productivity." (DCF stands for discounted cash flow.) The starting question for a firm is therefore which pain point to address.

**If the firm already has its templates,** Crunched fills them out and links into input sheets. A private equity associate who receives a counterpart's model can have Crunched link its "management scenario" into the associate's own leveraged buyout (LBO) model.

**If no model exists yet,** Crunched builds valuation models, business cases and analyses from scratch. A management consulting firm used it to produce fully linked market sizing models in hours instead of days.

**If review cycles are the bottleneck,** Crunched can serve as the first-pass reviewer between analysts and VPs. It checks models of any size for linking mistakes, logical flaws and finance-specific methodology errors, which saves iterations and raises VPs' confidence. One investment banking team saw such reviews, which typically required VP oversight, finish in minutes.

**If spreads and write-ups consume the day,** Anthropic's case study of Crunched offers two benchmarks with Claude Sonnet 4.5. Financial spreads went from 8+ hours to 1 hour, and company write-ups went from 8 hours to 20 minutes.